**My config is pinned to `claude-opus-4-7`. A coworker insists I must jump to a 5-series model to get structured outputs. True?**

Your coworker is mistaken: `claude-opus-4-7` supports structured outputs, Claude's stable feature for JSON responses that match a schema. Six 4-series models are supported in total:

- **Opus:** `claude-opus-4-8`, `claude-opus-4-7`, `claude-opus-4-6`, `claude-opus-4-5-20251101`
- **Sonnet:** `claude-sonnet-4-6`
- **Haiku:** `claude-haiku-4-5-20251001`

Two of those IDs end in a date suffix, `claude-opus-4-5-20251101` and `claude-haiku-4-5-20251001`, while the other four don't. For any other pinned 4-series model, compare its ID with this list.